**Case study: a checkpoint saved in spring, a key rotated in autumn**

Consider a verifier for the Access Transparency transparency log (beta, Compliance API) that saved its last verified checkpoint, a signed statement of the log's size and root hash, and was then paused for months. During the pause Anthropic carried out a planned rotation of the ECDSA signing key.

On restart the verifier calls `GET /v1/compliance/transparency_log/keys`. The JSON has `type` set to `transparency_log_keys`, an `origin`, and the non-empty array `log_keys`. The ECDSA group, which comes before other algorithms, now starts with the new key because it signs new checkpoints. The older keys sit behind it, newest first. Code that always uses the first entry would pick the wrong key for the spring checkpoint.

The old checkpoint still verifies. A rotation is a cutover: from some checkpoint onward the new key signs in place of the old one. In a planned rotation the newcomer is listed before its first signature, and earlier keys remain in `log_keys`.

Verification does depend on the file having been saved faithfully. The signature covers each byte before the blank line, including the body's final newline, so a storage step that trimmed whitespace from the body would break it. The lines after the blank line, one per signing key and each formed from an em dash (U+2014), the origin and a base64 value, must survive too.

The saved copy is a record of the past and cannot stand in for the present. The verifier fetches the latest checkpoint from `GET /v1/compliance/transparency_log/checkpoint` each time and never caches it, since a stale size makes newly served events appear uncovered.